**"Engineering lead" and its two kinds of specialist**

"Engineering lead" is the coordinator, on `claude-opus-5-6`, in an example Claude Managed Agents (beta) team for code changes. It writes the change itself and delegates two things. Review goes to read-only reviewer threads, several of which receive the same brief, and testing goes to a test writer that gets a self-contained brief. When reports return, the lead removes duplicate findings and checks every remaining one against the code. Neither the fix nor the summary is handed to a specialist; the lead keeps both.